**If a worker asks Ask Aya something that's really a legal or immigration question, will it just give advice?**

The National Domestic Workers Alliance (NDWA) built guardrails to stop that. Ask Aya, its Claude-based tool, is designed not to stray into the unauthorized practice of law or into sensitive immigration questions. It refers workers instead to attorneys, to local affiliates, or to NDWA's fully staffed worker experience team. Anthropic's case study calls the tool's behavior in these high-stakes moments the hardest evaluation work. Laura Liibbe, NDWA's Senior Director of Product, said, "We are legitimately getting in contact with people based on those referrals."